A pet-name generator has grown from a weekend project into a small business. Its developer, reading through the request code, notices that nothing says where Claude's computation happens and wonders whether that can be chosen at all.

It can. Claude Platform introduced data residency controls on February 5, 2026, and they let a developer specify where model inference runs. The setting is the `inference_geo` parameter.

Two conditions came with the launch. US-only inference was priced at 1.1x, so a workload that otherwise cost $200 would cost $220 with that option. It was also available only for models released after February 1, 2026. Before adding `inference_geo` for US-only inference, the developer should check the release date of the Claude model the generator calls and allow for the higher price.